**Putting a math figure into words**

Read back as text, an inline `<svg>` conveys nothing about its picture, so the figure has to state its content in words that a student at that grade can read. One element names the structure as the item treats it, avoiding a label like "dice":

```html
<title>4 groups of 3 dots each</title>
```

A second element, `<desc>`, adds enough detail for the student to work the item using only that text. Students are the audience for both, which is why they are kept at grade reading level. The requirement comes from the `k12-check-for-understanding` skill in Anthropic's anthropics/k12-teacher-skills repository.